**Worked example: estimating token costs for Claude Sonnet 5**

A developer with an API account wants to estimate a month of token costs for an application built on Claude Sonnet 5. The estimate needs two counts: input tokens, the units of text sent to the model, and output tokens, the units of text that the model produces.

**Step 1: Choose the rates.** Anthropic's changelog entry of August 10, 2026 announced that the introductory pricing of Claude Sonnet 5 had become the standard price. The model stayed at $2 per million input tokens and $10 per million output tokens.

**Step 2: Price the input.** Suppose the application sends 30 million input tokens in the month. At $2 per million, that is 30 × $2 = $60.

**Step 3: Price the output.** Suppose it receives 4 million output tokens. At $10 per million, that is 4 × $10 = $40.

**Step 4: Add the two.** The month comes to $60 + $40 = $100. An output token costs five times as much as an input token at these rates, which is why 4 million output tokens account for 40 percent of the total even though the input volume is much larger.

**Step 5: Compare with an earlier estimate.** If the developer had made the same calculation under the introductory pricing, it would also have come to $100, because the two figures did not change. The August 10, 2026 entry, which applies to API accounts, told developers that they could keep building on Claude Sonnet 5 at the price they already had.